Claude Haiku 5.5, Claude Sonnet 4.6 and later (Sonnet 5, 5.5 and 5.6), and Claude Opus 4.6 and later (Opus 4.7, 4.8, 5, 5.5 and 5.6) each have a context window of 1M tokens and a max output of 128K tokens. Claude Fable 5, 5.1 and 5.2 match those limits, as do the limited-availability Claude Mythos 5, 5.1 and 5.2. Older models might still be available on Claude Platform, but the latest models should be the default where possible.